The team behind a website-building assistant wants a log line showing two numbers per session: how many tokens the conversation takes now, and how many it took originally. They use threshold compaction, the beta Claude Messages API feature that replaces older context with a summary held in a `compaction` block.

In the Python SDK, `client.beta.messages.count_tokens` returns both figures when it receives the `compact-2026-01-12` beta and the `compact_20260112` edit:

```python
client = anthropic.Anthropic()
messages = [{"role": "user", "content": "Help me build a website"}]
count_response = client.beta.messages.count_tokens(
    betas=["compact-2026-01-12"],
    model="claude-opus-5-6",
    messages=messages,
    context_management={"edits": [{"type": "compact_20260112"}]},
)

print(f"Current tokens: {count_response.input_tokens}")
print(f"Original tokens: {count_response.context_management.original_input_tokens}")
```

`input_tokens` holds the current count, and `context_management.original_input_tokens` holds the original one. The call applies `compaction` blocks that are already in `messages` and starts no new compaction.